Category sections in the asset-comps skill's competitive map (Anthropic's anthropics/life-sciences repository) give each Level 1 or 2 drug one paragraph: mechanism, key efficacy and safety, major limitations and, last, how it compares with the subject asset being assessed. The two sets of programs sharing rows in the Main rivals table get one paragraph per group instead. Minor standard-of-care drugs and marketed Level 3 or 4 drugs get a one- or two-sentence bullet under "Other programs". Level 3 and 4 programs still in development go in the Pipeline table. With three or more Level 2 drugs that get a paragraph, a category also gets a comparison table.